**Q: I'm on Docker Compose, so I'd only verify the two MCP tunnel images. How do I tell whether the check passed?**

The Claude Enterprise release check covers three artifacts, the Helm chart included. Run it with cosign 3 or later in bash or zsh, using digests from the MCP tunnel releases page:

```bash
(
  set -- \
    --certificate-identity-regexp '^https://github\.com/anthropics/(mcp-gateway|tunnel)/\.github/workflows/publish\.yml@refs/heads/main$' \
    --certificate-oidc-issuer https://token.actions.githubusercontent.com
  for REF in \
    us-docker.pkg.dev/anthropic-public-registry/charts/tunnel@<chart-digest> \
    us-docker.pkg.dev/anthropic-public-registry/images/tunnel-gateway@<gateway-digest> \
    us-docker.pkg.dev/anthropic-public-registry/images/tunnel-client@<client-digest>
  do
    cosign verify "$@" "$REF" > /dev/null &&
      cosign verify-attestation --type slsaprovenance1 "$@" "$REF" > /dev/null &&
      echo "Verified $REF" || exit 1
  done
)
```

An artifact gets a `Verified` line only after its signature and its provenance both check out, and the loop exits at the first failure. Count the lines. Three means you deploy by those digests. With any smaller number, don't deploy the release, and look up the fix under "Verification fails."